Exactly what the server sent, and in what sequence, can be checked in the Claude Console for any thread of a Claude Managed Agents (beta) session. With Developer or Admin access, open the session viewer, go to the Inspector side panel, and pick an event to read its raw JSON. The list covers the current thread only and follows server-sent order. This is the Events tab. Its extra Deltas view of event deltas requires that the message streamed while you had the page open.